**Briefing: AI, marketing and two sector overlays in a product-legal launch review**

**Subject.** This briefing covers the launch-review skill of the product-legal plugin, published in Anthropic's claude-for-legal GitHub repository, and specifically the last two default categories and two sector overlays (lists of sector-specific regimes) that touch similar subject matter.

**Category 7, Marketing claims.** The key question is whether any claims need substantiation. A launch with no marketing component skips this category automatically.

**Consumer/retail/marketing overlay.** For launches in this sector, Claude is told to surface FTC Act § 5, the Made-in-USA rule, the Green Guides, CAN-SPAM, TCPA (with Shaken/Stir for calls) and state sweepstakes/promotions law. Auto-renewal law is also listed: ROSCA, CA ARL, and two New York provisions, NY GBL § 527-a for consumers and GOL § 5-903 for B2B services. The skill attaches a note to verify which one applies.

**Category 8, AI governance.** Four questions make up this category. Does the launch use AI in any form? Is the use case in the registry? Is an AIA done? Were vendor AI terms reviewed? The category is auto-skipped only if Step 2 of the workflow, which includes an AI detection check, found no AI component.

**Employment/HR tech overlay.** A launch in this sector brings in Title VII, EEOC guidance on AI in hiring and the ADA. State AI-hiring laws on the list are IL AIVIA, NYC Local Law 144, and CA / CO / UT / NJ analogs that are under consideration or enacted. State biometric laws (IL BIPA and TX / WA analogs) are listed for video-interview and keystroke products, while FCRA is listed for background or verification products.